# Troubleshooting: "I Can't Tell Which Organization This Claude API Key Uses"

**Symptom.** A developer has a Claude API key stored in a shell variable, expects it to belong to a particular organization, and has no record that confirms this.

**Check.** Ask the Claude API directly. The Get Current Organization endpoint, `GET /v1/organizations/me`, returns information about whichever organization is associated with the authenticated key. Calling it with the key in doubt yields that organization's ID and name.

```bash
curl https://api.anthropic.com/v1/organizations/me \
    -H 'anthropic-version: 2026-10-21' \
    -H "Authorization: Bearer $ANTHROPIC_API_KEY"
```

In this curl command, the key travels in the `Authorization` header as a Bearer token. Confirm that `ANTHROPIC_API_KEY` holds the key under investigation, since the answer describes the organization of the key that was actually sent.

**Interpreting the answer.** The response body is an `OrganizationInfo` object, and two of its fields settle the question.

- Look at `name` first. This string is the organization's name, so it can be compared by eye with the organization you expected.
- Then look at `id`. This string is the ID of the organization in UUID format. If you have the expected organization's ID written down, compare the two values.

**Outcome.** When the returned `id` matches the ID you expected, the key is associated with the intended organization. A different `id` means the variable holds a key associated with another organization. In that case, replace the key and repeat the call to `/v1/organizations/me` to verify the new one.